`CMA_RISK_DETECTION__SERVE` in `.env` overrides the settings file for self-hosted Claude Managed Agents on Docker Compose. This matters when you set `serve: false` under `risk_detection` to turn off risk detection, the session review feature, on the server. Delete the line from `.env` and follow the Docker Compose restart step so that the file's value applies. Resume any paused agents that you still want first, as the console can't resume them once the feature is off.